Turning website visitors into sales pipeline takes several steps: spotting which accounts show high intent, researching the buyers, locating the right contacts, writing personalised outreach and saving companies to lists. A plugin on the Claude marketplace lets a user ask Claude for each of these steps, all from within Claude. That plugin is called Leadfeeder, and it works from the companies that visit the user's own website.